# Handover letter to the new owner of the spreadsheet agent

Hello,

You are inheriting an agent that drives a desktop spreadsheet program through Claude's computer use tool. It uses `computer_20251124`, a beta version that needs the `computer-use-2025-11-24` header on each request. Three things will save you time.

First, our Python executor pauses after a click because some applications take a moment to respond. Please keep the pause. It also records the type, parameters and result of every action, and that log is where troubleshooting starts.

```python
import logging
import time


def click_and_wait(x, y, wait_time=0.5):
    click_at(x, y)
    time.sleep(wait_time)  # Allow UI to update


def log_action(action_type, params, result):
    logging.info(f"Action: {action_type}, Params: {params}, Result: {result}")
```

Here `click_at` is our own function for sending the click.

Second, look at the prompt when the log shows a click on a completely different element from the one intended. The usual causes are an ambiguous instruction or similar-looking elements placed near each other. Say where the element is, in the style of "the blue Submit button in the bottom-right", and divide the interaction into smaller steps.

Third, the model affects how precisely clicks land. Among the models that use `computer_20251124`, Claude Sonnet 4.6 is mechanically more precise at clicking than Claude Opus 4.6, and it holds up better when screenshots have to be downscaled heavily. Claude Opus 4.7 is roughly comparable to Claude Sonnet 4.6 in click precision, and its higher resolution limit means that less downscaling is needed. Those three models support computer use only through `computer_20251124`, so switching among them leaves the tool version as it is.

Best wishes with it.